**Can Claude review my pull request while it's still a draft?**

*I don't want to mark it ready for review yet, but I'd like Claude's feedback now. Do I have to take it out of draft first?*

No. Claude Code Review skips drafts only for automatic reviews, and a comment command runs on a draft. Post `@claude review` as a new top-level comment on the draft pull request, with the command at the start of the comment on a single line. You need write, maintain, or admin permission on the repository. To confirm the request was accepted, look for a check run named **Claude Code Review** with the title **Code review queued...**, which changes to **Code review in progress...** when the review starts.